A Claude Enterprise organization's IP allowlist (beta) is its own list, set up by owners or primary owners. It lets people reach the covered Claude apps only from specific IP ranges, which makes a stolen user sign-in much harder for an attacker to use. The list binds the whole organization, and owners are subject to it too. A blocked user can still sign in and work in other organizations or in a personal account.